Port 9464 on a self-hosted Claude Managed Agents server answers without any credential, and who can use it depends on how it was opened. If the server Helm chart opened it, each server pod listens there, and whatever can route to a pod's address gets through unless a NetworkPolicy stops it. If it came from setting `OTEL_METRICS_EXPORTER` to `prometheus` while leaving the address unset, it is bound to `localhost:9464` and limited to the same machine. The listener on this port is the Prometheus metrics endpoint, which is off by default.